Getting more existing users connected is a benefit Anthropic describes for plugin developers. Someone who already holds an account with a plugin, meaning a connection between Claude and an app or tool, can use their Claude account to link to it. This account linking is part of Sign in with Claude, the sign-in option that entered beta on December 16, 2026.